A news-digest app's Claude costs fell in the latest test round while its quality score also slipped. The round's change list includes a rewritten prompt and a lower effort setting, and the two developers responsible each credit their own change for the saving and blame the other for the slip. The data cannot settle it.

An eval-driven cost search avoids this by moving exactly one lever per round. A lever is one axis of change, such as a prompt edit, an effort cut or a model swap. Each round also keeps a frozen arm, a configuration left unchanged for comparison. Wins and regressions then have a single possible author.

The team redoes the work as two rounds: effort alone, then the prompt alone. After each change it re-verifies cache health, because a lever change can silently invalidate prompt caching and look like a cost regression.